`text_delta()` is a method on stream events in the Claude API Rust SDK. A text delta is an incremental piece of Claude's output text, and the method returns it as an optional value. Code therefore matches the result with `if let Some(text)`, so the body runs only for events that carry text and is skipped for the others.

```rust
let mut stream = client.messages().create_stream(params).accumulate().await?;
while let Some(event) = stream.try_next().await? {
    if let Some(text) = event.text_delta() {
        print!("{text}");
    }
}
```